A platform engineer is about to give an AI agent write access to internal systems. His plan is simple: a person approves each sensitive action, and that approval is the safeguard. A colleague asks whether that is enough.

Anthropic's approach to securing its own agents says it is not. In "How Anthropic secures its agents," the company holds that giving an agent real access means planning for three things: overreach, hijacking and misuse. Human approval alone won't catch all of them.

For that reason Anthropic starts from a harder assumption, that any single layer can fail. Applied to the engineer's design, the approval step counts as one layer, and under Anthropic's assumption it can fail like any other. His plan would need to account for overreach, hijacking and misuse without depending on the human reviewer to stop every case.